An organization that has enabled the Compliance API might ask whether an automated setup process could switch it off. For automated provisioning, the answer is no: it never disables compliance settings. Those settings hold the `state` field, which reflects whether the Compliance API is enabled, and they are changed through `POST /v1/organizations/compliance_settings`, the Claude API's beta endpoint named Update Compliance Settings.